**What decides whether a user's own MCP server loads in a Code session**

A user of Claude Desktop on 3P might add an MCP server and then find it missing from a Code session. Which servers load is set by managed policy, meaning the Claude Code managed settings that the app produces from the organization's Claude Desktop configuration keys. The user-side definitions that this policy governs come from three places: the `claude mcp add` command, the `.mcp.json` file of a project, and the file `~/.claude.json`.